A vault in Claude Managed Agents is the place where a session's credentials live. It holds credentials for MCP servers and also `environment_variable` credentials for non-MCP services such as CLIs, SDKs and direct API calls. Credentials are created with `client.beta.vaults.credentials.create`, and a session gains access to them through its `vault_ids` field. For OAuth, Anthropic refreshes tokens automatically, using the refresh token stored in the vault.